`prefix_mismatch_behavior`, when absent from a Claude Message Batches item, leaves the handling of invalid thinking blocks to the API. A block is invalid when it fails the prefix check, which confirms that the content before it is what it was when Claude produced the block. The API drops such blocks and the item gets no 400 error for them. There is one exception to the dropping: some models can let the invalid blocks through. Code that processes batches should therefore not assume every failing block was removed when the setting was omitted.